# Code review: a per-group activity report

The Python function below processes a parsed response from the Claude API's List User Activity endpoint, `GET /v1/organizations/analytics/users`, which is open to Claude Enterprise organizations using a `read:analytics` key. The request used `group_by[]=rbac_group_id`, which aggregates member rows by role-based access control (RBAC) group.

```python
def summarize(body):
    report = {}
    for row in body["data"]:
        report[row["rbac_group_name"]] = row["last_activity_date"]
    return report
```

**Keyed on the wrong field.** `rbac_group_name` is a display name, supplied when name resolution is available. It is null for a deleted group or one whose name could not be resolved, so several such groups would collapse into a single `None` entry. The stable key is `rbac_group_id`, the tagged `rbac_group_...` identifier that the spend-limits API spells identically. That field appears only because the request grouped by it.

**Unclear meaning of the date.** On a grouped row, `last_activity_date` is the latest day on which any member of the group was active, and in single-day mode it is just the requested `date`. It does not show that every member was active that day. The field can also be omitted, so direct indexing may raise `KeyError`.

**Pagination ignored.** Alongside `data`, the response carries `next_page`, an opaque cursor. Results are complete only when it is null.

Suggested revision:

```python
def summarize(body):
    report = {}
    for row in body["data"]:
        group_id = row["rbac_group_id"]
        report[group_id] = {
            "label": row.get("rbac_group_name") or group_id,
            "latest_member_activity": row.get("last_activity_date"),
        }
    has_more = body["next_page"] is not None
    return report, has_more
```